An inventory spreadsheet at a public aquarium lists two deployments of the software that connects Claude to the animal-feeding schedule, yet the admin screen shows three trusted authorities. The developer asks around, and no colleague claims the third.

The connection is a Claude Enterprise MCP tunnel, and an unexplained entry has a defined outcome. First, check the certificate authority (CA) fingerprint of each install of the tunnel stack. If that check is complete and nobody can account for a CA on the tunnel, treat the tunnel as compromised. The same rule covers a token that nobody can account for. The compromise response then shuts the tunnel down and replaces it, since an intruder with the connect token and a certificate's private key can run a proxy that Anthropic trusts and read the aquarium's requests.